**Q: Where does diligence-issue-extraction get its categories and thresholds? And what if I never set up a deal file?**

The skill, from the corporate-legal plugin in Anthropic's claude-for-legal repository, loads two files. The practice-level file, `~/.claude/plugins/config/claude-for-legal/corporate-legal/CLAUDE.md`, supplies the diligence structure (categories and materiality thresholds) and the issues memo format, which governs how findings are stated. The deal-level file, `~/.claude/plugins/config/claude-for-legal/corporate-legal/deals/[code]/deal-context.md`, supplies thresholds specific to that deal and the location of the virtual data room (VDR). Here `[code]` stands for the deal code.

When deal-context.md does not exist, the skill instructs Claude to ask which deal the work is for.